Claude's reply arrives in the Anthropic Go SDK as a list of content blocks, so printing its text means visiting each block and picking out the text ones. Range over the `Content` field of the response returned by `client.Messages.New`, and switch on each block's type. The call that enables the switch is `AsAny()`, and the case carrying `Text` is `anthropic.TextBlock`.

```go
for _, block := range response.Content {
    switch b := block.AsAny().(type) {
    case anthropic.TextBlock:
        fmt.Println(b.Text)
    }
}
```